**Reading SEP-1686, I see both `modelcontextprotocol.io/task` and `modelcontextprotocol.io/related-task`. Typo, or two different things?**

They are two separate `_meta` keys. In SEP-1686, the MCP tasks proposal created 2025-10-20, the request that creates a task carries `modelcontextprotocol.io/task`. The sample `tasks/get` (fetch state) and `tasks/result` (fetch result) messages, both requests and responses, instead carry the task ID under `modelcontextprotocol.io/related-task`:

```json
"_meta": {
  "modelcontextprotocol.io/related-task": {
    "taskId": "786512e2-9e0d-44bd-8f29-789f320fe840"
  }
}
```

In those sample requests the same `taskId` also appears directly in `params`. SEP-1686 records the experimental tasks design of the `2025-11-25` specification, so verify both key names against the current specification before relying on them.